**Glossary for admins offering Enterprise Frontier Safeguards on Claude Platform**

These terms come up when an approved company sets up workspaces to offer Enterprise Frontier Safeguards (EFS) to its customers.

**Access Transparency.** A record of when Anthropic personnel access covered data. EFS turns it on for the workspace. The record has gaps: it might stay empty for up to 2 hours after it turns on, and in an existing workspace that carries traffic, some requests can stay uncovered for as long as they're kept.

**Anthropic Human Review.** An Anthropic team's review of what safety monitoring finds. Any new or existing workspace loses it when EFS is turned on, and that ends Claude Code data sharing in the Development Partner Program across the organization.

**Anthropic managed.** The Claude Console card for storage that Anthropic runs. It matters in the separate workspace, with EFS off and Human Review on, that a company creates before serving customers who aren't eligible for EFS. Models that require 30-day data retention need this card there.

**Case review by.** A line in the workspace's side panel on the Workspaces page. For an EFS workspace it should read **My organization** or **My organization (approved user profiles only)**. This is one of two checks. The other is confirming, before real traffic flows, that the bucket change took effect, since Sealed Safety Data might go to Anthropic-managed storage until then.

**Legacy Zero Data Retention (Legacy ZDR).** The condition that decides how an EFS workspace treats batches. With Legacy ZDR in the organization, new batches are refused. Without it, Anthropic stores batch prompts and responses outside the company's bucket.